**Ownership when many teams share one agent**

The GitHub repository anthropics/single-agent-loop-kit is a starter kit for moving a multi-agent system toward one agent loop that loads skills and tools on demand. When several teams contribute to a single agent, someone has to decide who may change which part. The kit answers this with a template file, `skill/templates/CONTRIBUTING-skills.md`, which opens with the words "One agent, many teams." The template says who owns what and what has to be true before a new skill or tool ships. Teams that use it are told to adapt its names and paths to their own repository.

The template divides ownership among three kinds of team.

The central agent team owns three things. It owns the system prompt, and nobody else edits it. It owns the shared end-to-end eval. It also owns the review of new skills, tools and evals.

Domain teams own the skills. Each skill and the eval that goes with it belong to a domain team, and one named person on that team is responsible for them.

Tools follow the APIs behind them. Whichever team owns the API that a tool calls also owns the tool.

On the size of the central team, the template is direct: "Keep the central team small. Its job is end-to-end quality, not writing every skill." The ownership table reflects this. The central team reviews skills and holds the shared eval, while each skill and its eval sit with a domain team.

The kit's README describes the repository as a reference implementation that is not maintained and not accepting contributions.